An agency maintains two restaurant booking sites, one in Ruby and one in PHP, and both draft confirmation emails with the Claude API. The developers handle a missing model and a rate limit, but they are unsure what should catch the remaining HTTP error responses.

In both SDKs the chain ends in the status base class, after the specific classes. Ruby uses `APIStatusError`:

```ruby
rescue Anthropic::Errors::NotFoundError    # 404
  # ...
rescue Anthropic::Errors::RateLimitError   # 429
  # ...
rescue Anthropic::Errors::APIStatusError   # status base class
  # ...
```

PHP follows the same sequence with classes from `Anthropic\Core\Exceptions\*`: catch `NotFoundException` for a 404, then `RateLimitException` for a 429, then `APIStatusException`. Placing the base class last lets the narrower clauses handle their own statuses first.